**Q: My webhook hook slows the agent down. Can it run in the background and still deny the call if the webhook says no?**

It can run in the background, but then it can't deny anything. By default, the agent waits for a Claude Agent SDK hook to return before proceeding. Returning an async output tells it to continue immediately: use `async: true` in TypeScript, or `async_` in Python, where the underscore avoids the reserved keyword.

Since the agent has already moved on, an async output can't block the operation, modify it, or inject context into it. Reserve async outputs for side effects such as logging, metrics, webhooks and notifications. If the webhook's answer must decide whether a tool call goes ahead, keep the default waiting behavior and return a `permissionDecision` from a `PreToolUse` hook.